A version string, a set of beta values and a workspace ID can each travel as a header when listing files through the Claude API's beta Files API, and all three are marked optional on that endpoint. The version string, such as `2026-10-21`, goes in `anthropic-version`. The array of `AnthropicBeta` values goes in `anthropic-beta`. The workspace ID goes in `anthropic-workspace-id`. The endpoint that takes them is `GET /v1/files`, known as List Files.